An e-learning vendor sells three Claude-based products to corporate clients: a course builder, a quiz grader, and a study chat. It plans to offer clients Enterprise Frontier Safeguards, and a developer has already begun a script that registers customers with Anthropic in bulk.

The script should wait. It would be creating user profiles, the Claude Platform feature that lets Anthropic tell one end customer's requests apart from another's, and the right count isn't known yet. A platform that offers end customers Enterprise Frontier Safeguards has to classify each offering first, because the classification sets how many user profiles it needs. The same order applies to a platform offering zero data retention on certain models.

So the vendor classifies the course builder, the grader, and the chat, and only then calls `POST /v1/user_profiles`. Doubts about any part of a product go to the Anthropic account team.